**Q: scvi-tools can't use my GPU because of a CUDA version mismatch. Am I right that it's PyTorch I need to reinstall, with a CUDA-specific index URL?**

Yes. The scvi-tools troubleshooting guide in Anthropic's bio-research plugin resolves the mismatch by reinstalling PyTorch with the matching CUDA build. Check the system's CUDA first with `nvidia-smi` and `nvcc --version`, then run the one command that corresponds to it. The guide gives commands for two versions, where the `cu118` index URL is for CUDA 11.8 and the `cu121` index URL is for CUDA 12.1:

```bash
# For CUDA 11.8
pip install torch --index-url https://download.pytorch.org/whl/cu118

# For CUDA 12.1
pip install torch --index-url https://download.pytorch.org/whl/cu121
```

These two commands are alternatives, and only the final part of the URL differs between them.